The Kubernetes Operations skill, an example in the enterprise-devops sample plugin from plugin-dev (anthropics/claude-plugins-official), sorts three workload types by purpose. Deployments serve stateless applications and offer rolling updates for zero-downtime deployments, rollback after a failed deployment and replica management for scaling. StatefulSets serve stateful applications, giving stable network identities, persistent storage, and ordered deployment and scaling. DaemonSets serve node-level services, with log collectors, monitoring agents and network plugins given as the typical cases.